Appending a `role: "system"` entry to `messages` in the Messages API is the only listed way to introduce a system instruction mid-conversation on four platform options: Microsoft Foundry (hosted on Azure), Microsoft Foundry (hosted on Anthropic), Claude Models on Google Cloud (Google managed) and Amazon Bedrock (bedrock-runtime), where it requires InvokeModel instead of Converse. A second way, sending a `system.message` event to a Managed Agents session, is listed for Claude Platform on AWS in addition to the Messages API. Both are forms of mid-conversation system messages.